**Q: When do I choose which Claude organization applies from the vendor's link? Is it something to sort out once the form is open?**

Settle it earlier, before you open the link. Your company sends Anthropic a single application for Enterprise Frontier Safeguards (EFS, in beta) or the data retention exemption, and that one application stands for the whole company. You don't repeat it for each organization. If your company has more than one Claude organization, decide which of them applies, then open the vendor's link to the Verification Portal and sign in to that organization. You need the Organization Admin role in it. The link lasts only about an hour, which is another reason to have the decision made in advance.